**Q: Since our MCP server sits behind a Claude Enterprise tunnel, can we skip auth on it?**

Don't skip it. An MCP tunnel carries Claude's requests from claude.ai to a private Model Context Protocol (MCP) server, and it serves only the organization that created it, but it doesn't authenticate callers. The recommended practice is to require OAuth, with authentication on each MCP server that the tunnel reaches. If you route to several servers, every one of them needs it.

A private authorization server doesn't block this. When the authorization server is internal like the MCP server, you can set up OAuth sign-in through the tunnel.